Nobody at the landscaping software company touched the code or the secrets, yet on Monday one of two scheduled jobs began failing while the other kept running. The failing job receives a 401 `authentication_error` from the Compliance API:

```text
API key has expired.
```

This message means that a Console Admin API key (`sk-ant-admin01-...`) has passed its expiration date. The fix is to create a new key and move the job over to it. Waiting or resending with the old key does not help, because a 401 is not retryable until the credential is replaced.

The second job uses a Compliance Access Key (`sk-ant-api01-...`), and Compliance Access Keys are not created with an expiration date. The message therefore points the developer to the Admin API key. It also differs from `API key has been deactivated.`, which indicates a disabled or deleted key.